# Briefing: building a cross-organization Claude usage report

A parent organization can report on its child organizations through the Usage and Cost Analytics API, which is in beta. The credential is a `read:analytics` key created at the parent organization level.

That key matters because `organization_id` is reserved for it. Any other caller that groups by `organization_id` or filters on it receives an error. With the parent key in `ANTHROPIC_API_KEY`, the Python SDK call is:

```python
import anthropic

client = anthropic.Anthropic()

rows = client.beta.organization.analytics.usage.list(
    starting_at="2026-09-01T00:00:00Z",
    ending_at="2026-10-01T00:00:00Z",
    group_by=["organization_id", "model"],
)
```

To narrow the report, use the `organization_ids` filter, spelled differently by client:

| Client | Name |
|---|---|
| curl | `organization_ids[]` |
| Java | `organizationIds` |
| PHP | `organizationIDs` |
| C# | `OrganizationIds` |
| Go | `OrganizationIDs` |

Like the other list filters, it holds up to 100 values and matches any one of them. A second filter, such as `models[]`, must also match. Most groupable dimensions have such a filter, usable with or without grouping.

Pick extra dimensions with organization type in mind. `model` and `actor` work for every organization, `api_key_id` only for Claude Console organizations, and `slack_channel_id` only for Claude Enterprise organizations. An inapplicable dimension usually comes back `null`, and its filter matches nothing.

A few others fail with an error. `rbac_group_id` does so where teams aren't available. `claude_project_id` and project tags return `400` unless the organization is Claude Enterprise with access to project tags, and the same rules govern included chat and session tags. Parent organization keys follow separate rules for projects and project tags, so check those before adding them.